**Flashcards: Claude citations, availability and data handling**

These cards cover citations on Claude Platform, the feature that returns the supporting document passages for the claims in Claude's answer. ZDR stands for zero data retention.

**Card 1**
Front: Citations have a ZDR status and a HIPAA status. Which of them carries a condition?
Back: ZDR. It reads Eligible, with restrictions that apply to Covered Models. HIPAA reads Eligible and nothing more.

**Card 2**
Front: A draft says, "Restrictions on Covered Models are attached to the HIPAA status of citations." What is the correction?
Back: The note belongs to the ZDR status. Its presence there is the one difference between the two listed statuses.

**Card 3**
Front: Compare citation support on Microsoft Foundry with support on the first-party Claude API.
Back: They are listed alike. On both, the Messages API has citations as Available for all models.

**Card 4**
Front: A developer on Microsoft Foundry asks which subset of Claude models can cite. What is the answer?
Back: There is no subset. The Messages API entry covers all models on that platform, and citations are available on every model.

**Card 5**
Front: Name the Claude Platform offering where citations are marked Not available.
Back: Managed Agents. The only API listed with citations is the Messages API.

**Card 6**
Front: Which endpoint do the ZDR and HIPAA statuses of citations apply to?
Back: `/v1/messages`, the only endpoint named for them.